**Five misreadings of the Compliance API's effective organization settings**

The Claude Compliance API endpoint `GET /v1/compliance/organizations/{org_uuid}/settings` reports the settings enforced on one linked organization. Each claim below sounds reasonable and is wrong.

**"No row, so the feature is disabled."** Rows are omitted when the organization's administrators have no say over the setting, either because Anthropic policy controls it or because the organization doesn't have it available. Record the gap as "not controllable by this organization's administrators." The rows you receive vary from one organization to the next.

**"We switched the allowlist on, so `ip_allowlist_enabled` must be `true`."** Two conditions have to hold together: the allowlist is on, and it contains at least one active range. The row describes enforcement, not the last configuration that was saved.

**"A 404 proves the organization isn't there."** An identical 404 Not Found answers an unknown organization, an ID that isn't a valid UUID, an organization outside your parent's tree, and a parent that lacks access to this endpoint. The last case exists because the endpoint is enabled for each parent organization apart from the rest of the Compliance API. If nothing but 404 ever comes back, contact your Anthropic representative.

**"The `api_keys` array will let me recover a lost key."** That array describes Compliance Access Keys through `type` (`compliance_api_key`), `id`, `name`, `scopes`, `is_active`, `created_at`, `expires_at`, and `created_by_id` (the creator's user ID, or `null`). The secret value is never among them.

**"This response shows me the history."** It shows the state at the moment of the read, and no snapshot is kept. For who changed what and when, query the Activity Feed, where changes to most of these settings appear as events. Results of Anthropic's recommended security controls are a separate subject, Security posture in the Compliance API.